A saved local environment in Claude Desktop is where you add your own proxy or certificate value for a local session. It matters because, when the environment that Desktop starts a session with already sets a proxy or TLS variable, Claude Code can ignore that variable's value in any settings file. There is one exception: if your organization deploys a proxy variable that you also add to a saved local environment, local sessions use your organization's value.